**I asked Claude to "make a deck" and got a local file. I wanted it in Google Slides. What happened?**

Asking for a generic "doc" or "deck" without naming Google makes Claude create a local file. Name the Google product instead, for example: "make a Google Slides deck from these notes."

Live editing of Google files needs the Google Docs, Sheets, and Slides connectors. Turn them on by clicking the plus sign in the chat, hovering over "Connectors," and toggling them. If the connector is off when you ask Claude to edit a Google file, Claude prompts you to connect it and then continues with your request. To work on an existing file, paste its Google Docs, Sheets, or Slides link into the chat.